A platform engineer notices that his agent host makes a network call to its Model Context Protocol (MCP) server each time the model asks what a workflow's folder contains, although the host already holds a full list of those files.

Under the MCP Skills extension (`io.modelcontextprotocol/skills`), that list is the manifest: the `resources` field of a skill's entry, naming `SKILL.md` and every supporting file with URI, SHA-256 digest and byte size. For skills that have a manifest, a host may answer directory queries from it. This is permitted and not required.

Some skills generate their content and set `resources` to `"dynamic"`, leaving no manifest to consult. Directory reading through `resources/directory/read` also supports these dynamic skills and other resource trees. That method is optional, and a client must not call it unless the server declares `directoryRead: true`.